The default is not always the newest release installed in a `cloud` environment of Claude Managed Agents (beta). Python 3.12 and 3.13 are present, along with 3.10, yet the default is 3.11. Node.js 24 is present, yet the default is 22. Ruby is the case where the highest version wins: 3.3 is the default, with 3.1 and 3.2 beside it. Those three defaults are what the agent gets from typing `python3`, `node` and `ruby` in the Anthropic-managed sandbox.